**Q: How many ways are there to authenticate against Zoom with OAuth? I'm new to this and keep running into different names.**

Four, according to the OAuth flows guide in the Zoom plugin. The Zoom plugin is a partner-built Claude plugin in the GitHub repository anthropics/knowledge-work-plugins, made for planning, building and debugging Zoom integrations. Its guide says Zoom supports these OAuth 2.0 flows:

1. Server-to-Server OAuth, usually shortened to S2S OAuth
2. User OAuth, also called User Authorization OAuth
3. Device Flow
4. Chatbot

Each flow fits a different kind of app and has its own grant type, which is the `grant_type` value an app sends when it asks Zoom for a token.